**Q: Aren't skills in Claude Code basically the same as CLAUDE.md? I assumed both get loaded every time I start a conversation.**

Only one of them does. In Claude Code, the CLAUDE.md file loads into every conversation, always, whatever you are working on. Skills load on demand: a skill's instructions join the conversation only when Claude matches your request to that skill.

That loading difference should guide where you put instructions. Anything Claude must follow in every conversation belongs in CLAUDE.md. Anything that matters only for certain tasks can live in a skill, where it stays out of the context until a relevant request activates it.